**One workspace sends both its safeguards data and its transcripts to the same S3 bucket. Does removing the bucket take two API calls?**

A single Admin API request covers it. With customer-owned storage for Enterprise Frontier Safeguards (EFS, in beta), two workspace fields can name your bucket: `inference_data_privacy.safeguards_storage` and `inference_data_privacy.transcripts_storage`. Set each one that names the bucket to type `internal`. This Python example also turns Anthropic Human Review back on, because Anthropic might refuse a detach that leaves it off:

```python
client = anthropic.Anthropic()

client.beta.organization.workspaces.update(
    "wrkspc_01JwQvzr7rXLA5AGx3HKfFUJ",
    inference_data_privacy={
        "safeguards_storage": {"type": "internal"},
        "transcripts_storage": {"type": "internal"},
        "human_review": {"type": "enabled"},
    },
    betas=["efs-2026-10-01"],
)
```

Setting `safeguards_storage` to `internal` takes the workspace off EFS, and the detach doesn't take effect right away.